`max_uses` on the `web_search_20250305` tool sets the maximum number of times that web search tool can be used within one Claude Messages API request. The field is optional and takes a number or null. Its minimum is 1, so a value of 0 is outside the allowed range. The entry below permits up to three uses in the request:

```json
{
  "type": "web_search_20250305",
  "name": "web_search",
  "max_uses": 3
}
```